Union and concatenation only ever add. In @Claude's inheritance rules, union governs skills and plugins, while concatenation governs custom instructions. An admin who wants one Slack channel to go without a plugin, skill or instruction supplied at the workspace or org level therefore cannot achieve it from the channel's overlay. The `config-guide` skill in Anthropic's claude-tag-troubleshoot plugin states this as a limit on any child agent scope.